**Q: Are Anthropic's own plugins affected by `allowManagedPermissionRulesOnly`? I assumed anything official always gets a pass.**

The Anthropic exemption has conditions. In Claude Code v2.1.284 or later, the setting leaves the `allowed-tools` field (where a plugin's skills and commands pre-approve tools) alone for these Anthropic sources:

- Built-in plugins.
- An official marketplace registered from Anthropic's GitHub organization with no `ref` or `path` field.
- In cloud sessions, synced plugins that claude.ai marks as official. Synced plugins are the ones Claude Code downloads from the user's claude.ai account.

A source that meets the marketplace condition looks like this:

```json
{ "source": "github", "repo": "anthropics/claude-plugins-official" }
```

Adding `ref` or `path` takes it outside the Anthropic category, though a declaration in managed `extraKnownMarketplaces` is a separate route to exemption.